A new hire on a security team keeps needing particular details rather than long lists: information on the company, one supplier, one piece of supporting material, or a user's identity. She asks a coworker which actions in their Claude integration fit.

The coworker points her to the Drata plugin's page in the Claude marketplace. It shows three tools that start with "get": Drata_getCompany, Drata_getEvidence and Drata_getVendor. It also shows one tool that starts with "lookup", Drata_lookupUserIdentity. Her four needs line up with these four names: company, vendor, evidence and user identity. Two of them have list counterparts, Drata_listEvidence and Drata_listVendors, for when she wants many records instead. Drata_lookupUserIdentity is the only lookup tool among the plugin's 24.